**Q: I got `CLIJSONDecodeError` from `claude-agent-sdk`. That always means Claude Code sent malformed JSON, doesn't it?**

Not always. The Python Agent SDK raises `CLIJSONDecodeError` in two situations: when JSON parsing fails, and when one message from the Claude Code CLI is longer than the `max_buffer_size` limit. The limit can be raised if message length is the cause. The exception subclasses `ClaudeSDKError`, the base class for all SDK errors, and exposes `line`, the line that failed to parse, and `original_error`, the original JSON decode exception.

```python
# inside an async function
try:
    async for message in query(prompt="Create a Python web server"):
        print(message)
except CLIJSONDecodeError as e:
    print("line:", e.line)
    print("cause:", e.original_error)
```